# A first-day conversation about Claude Managed Agents and the Anthropic SDKs

*A new engineer and a teammate talk through Claude Managed Agents, a beta feature with the header `managed-agents-2026-04-01`.*

**New engineer:** I write mostly Rust and a little PHP. Am I stuck with Python?

**Teammate:** No. There are eight SDKs: Python, TypeScript, Java, Go, C#, Ruby, PHP and Rust. Both of your languages install a companion, though. In Rust you follow `cargo add anthropic` with `cargo add tokio --features macros,rt-multi-thread`. In PHP, `composer require` takes `"anthropic-ai/sdk"` together with `"guzzlehttp/guzzle:^7"`.

**New engineer:** Is the package always called `anthropic`?

**Teammate:** It is for `pip install`, `bundle add` and `cargo add`. The npm name is `@anthropic-ai/sdk`, `dotnet add package` wants `Anthropic` with a capital, `go get` uses `github.com/anthropics/anthropic-sdk-go/v2`, and Gradle or Maven uses `com.anthropic:anthropic-java:3.27.0`.

**New engineer:** I still have to read our Python code. Where are the calls?

**Teammate:** Under `client.beta`. You will meet `client.beta.agents`, `client.beta.environments`, `client.beta.sessions` and `client.beta.sessions.events`. Here is the first of them in use:

```python
from anthropic import Anthropic

client = Anthropic()

agent = client.beta.agents.create(
    name="Test Writer",
    model="claude-opus-5-6",
    system="You write unit tests for Python modules.",
    tools=[
        {
            "type": "agent_toolset_20260401",
            "configs": [
                {"name": "web_search", "enabled": False},
                {"name": "web_fetch", "enabled": False},
            ],
        },
    ],
)
```

**New engineer:** So an agent is a label, a model, instructions and tools?

**Teammate:** Those are the four arguments here: `name`, `model`, `system` for the system prompt, and `tools`, which in this case holds the prebuilt toolset with its two web tools disabled. What comes back has `agent.id` and also `agent.version`.